**Timeline: how the Canopy monorepo gets built**

Canopy is a JIRA-like project management app specified in `prompts/canopy/BUILD_PLAN.md`, a file in Anthropic's riv2025-long-horizon-coding-agent-demo repository. The repository was built for the AWS re:Invent 2025 demo and is now archived. The plan requires the coding agent to structure its `generated-app/` directory as an npm-workspaces monorepo with five workspaces, each tied to a phase.

**Phase 1, `shared/`.** The API contract is written first. The package is named `@canopy/shared` and depends on zod. Its `src/schemas/` folder holds Zod schemas for common, project, issue, sprint, board, comment and search. `endpoints.ts` is a route map with typed requests and responses, and `types.ts` consists of `z.infer<>` types that are never written manually.

**Phase 2a, `infrastructure/`.** The AWS CDK stack in `lib/canopy-stack.ts` defines API Gateway, Lambda, DynamoDB and S3/CloudFront. The CDK app entry point is `bin/canopy.ts`.

**Phase 2b, `backend/`.** Lambda handler files cover projects, issues, sprints, boards, comments and search, and they validate with schemas imported from `@canopy/shared`. The DynamoDB client and table helpers live in `lib/db.ts`, while `index.ts` is the Lambda entry point and acts as the router.

**Phase 3, `frontend/`.** In the React/Vite app, `api/client.ts` is a typed fetch wrapper that uses the shared endpoints. React Query hooks wrap that client, and UI components consume the hooks.

**Phase 4, `e2e/`.** End-to-end Playwright tests go in `api.spec.ts` and `app.spec.ts`.

Outside the five workspaces, the monorepo root holds `tsconfig.base.json`, a shared TypeScript config that is strict and set to ES2022, along with `claude-progress.txt` and `tests.json`.